The developer of a railway's track-inspection report writer has spent an hour searching for a request option that would unlock stronger safeguards for the tool, and wonders which step is missing.

Enterprise Frontier Safeguards (EFS), in beta on Claude Platform, is set up in the Claude Console, and access begins at the organization level. Someone holding the Organization Admin role accepts the terms for the organization. A developer without that role needs to bring in an admin. The step is skipped when the Anthropic account team has already given the organization access.

Eligibility comes first, though. Only eligible organizations can get EFS, so if Anthropic hasn't approved the railway's organization, the company applies for EFS before anything else. Getting access doesn't turn EFS on for any workspace; that is a later step. Accepting the terms does turn on the Compliance API, which starts recording activity.